# Troubleshooting `multiagent` errors in Claude Managed Agents

These entries cover the `multiagent` field of Claude Managed Agents (beta), in which a coordinator agent delegates to a roster of other agents.

**Saving the coordinator returns a 400 validation error, and some agents pin a geography.** An agent can pin its inference geography with `model.inference_geo`. Across a team these pins have to be uniform: the coordinator and every roster member carry one identical value, or none of them has a pin. A pinned coordinator with one unpinned reviewer is a mismatch. Compare the `model` setting of each agent and align them.

**The agent saved correctly, but creating a session returns a 400.** The same check runs when a `model` override at session creation changes any of the pins. Inspect the override, and either remove its pin change or keep the resulting values identical across the coordinator and its roster.

**`multiagent_20261001` or an advisor does not work on Amazon Bedrock.** On Bedrock the field accepts one type only:

```json
{"type": "coordinator", "agents": ["agent_abc123"]}
```

Advisor models are unavailable on that platform as well. The `coordinator` type delegates only to its listed agents and cannot start workflow runs (background programs that run many agents in phases), so a Bedrock design has to rely on the listed agents.

**The type is rejected on another platform.** Outside Bedrock, `multiagent_20261001` requires the `managed-agents-2026-04-01` beta header. The SDK sets it automatically on `client.beta.agents.*` and `client.beta.sessions.*` calls, and multiagent needs no further header. If the API still refuses the type, read the error message and leave the beta headers that your code sends as they are.